**Q: Every gateway model in my Claude Code `/model` list just says "From gateway". Isn't that text hardcoded?**

It was before v2.1.257, when all discovered entries carried that text. From v2.1.257, each model found through gateway model discovery shows the `description` your gateway returned from `/v1/models`, collapsed to a single line. "From gateway" now appears only as the fallback for an entry that has no `description`. So you're either on an older Claude Code release or your gateway omits the field. An entry like this one supplies it:

```json
{
  "id": "claude-sonnet-4-6",
  "description": "Default model for everyday coding tasks"
}
```